**Getting from tenant level to an organization's admin view in Claude for Government**

When a tenant administrator in Claude for Government needs to look at one organization's own admin view, two routes are available from the tenant admin portal. One is to open the view from the Organizations page, which works for any organization. The other is to scroll to the foot of whichever tenant admin page is open and click the **Switch to org view** link.